**Ruby dev here. The Claude Opus 5.6 migration has me changing `system_` and my tool list. Thousands of sessions are still open. Deploy to all of them at once?**

Aim those changes at new conversations. Any migration step that alters the system prompt or the tool definitions should take effect when a conversation starts. In the Messages API these fields are `system` and `tools`; the Ruby SDK names the first one `system_`, and the C# and Go SDKs use `System` and `Tools`.

Changing them in a session that is already running is the harder route: you might need to drop the blocks that fail in order to apply the change there. A simple rollout gives new sessions the updated prompt and tools and leaves the open sessions' values alone.